**Q: I'm new to this. My understanding is that the Claude Tag API needs one permission on the API key for reading and a different one for making changes. Is that so?**

Yes. The beta Claude Tag API checks the scope on the API key against what the request does. A read needs the scope `read:claude_tag`, and a change needs `write:claude_tag`.

When the key lacks the scope that the request needs, the API responds with HTTP 403 and the error code `api_key_scope_missing`. The details object, `BetaAPIKeyScopeMissingErrorDetails`, carries only that code:

```json
{"error_code": "api_key_scope_missing"}
```

If this appears on an update, check the key for `write:claude_tag`. If it appears on a lookup, check for `read:claude_tag`.